A developer at a small logistics firm is asked to connect the company's order system to its Zoom mailboxes. Before writing any code, she wants one list of every mail call that Zoom exposes.

The Zoom plugin has that list. It is a partner-built Claude plugin for planning, building and debugging Zoom integrations, kept in Anthropic's GitHub repository `anthropics/knowledge-work-plugins`. Its `rest-api` skill contains the reference file `references/mail.md`:

```
partner-built/zoom-plugin/skills/rest-api/references/mail.md
```

The file calls itself the "Authoritative endpoint inventory for Mail." It mirrors the official Zoom API Hub OpenAPI document for the Mail product area. Its tables give each Zoom Mail API operation's HTTP method, endpoint path, summary and operation ID, grouped by tag, so she can find a call by topic.